**Q: What's the trade-off in spelling out model names in `fallbacks` for Claude's server-side fallback?**

You gain price predictability and take on maintenance. Server-side fallback (beta, header `server-side-fallback-2026-07-01`) has the Claude API retry a refused request on another model, and each attempt is billed at the prices of the model that ran it. When you name your fallback models in a list, you know before sending anything which model prices can apply. If the list holds only `claude-sonnet-5-6` and `claude-opus-5-6`, those are the fallback rates to plan for. The cost is that the list is now yours to maintain: keeping it current is your job.